**What `message_start` has and what it lacks**

`message_start`, the first event of a streamed Claude Messages API response, contains a message that includes `usage.input_tokens` but has `stop_reason` set to `null`:

```sse
event: message_start
data: {"type": "message_start", "message": {"id": "msg_1nZdL29xx5MUA1yADyHTEsnR8uuvGzszyY", "type": "message", "role": "assistant", "content": [], "model": "claude-opus-5-6", "stop_reason": null, "stop_sequence": null, "usage": {"input_tokens": 25, "output_tokens": 1}}}
```

The final stop reason, for example `end_turn`, comes later. Read it from the `delta` of a `message_delta` event, which also reports `usage.output_tokens`.